**Reference: where the ip-legal plugin stores matter data**

The matter-workspace skill of the ip-legal plugin, in Anthropic's claude-for-legal repository, keeps all matter data under one directory:

```
~/.claude/plugins/config/claude-for-legal/ip-legal/
├── CLAUDE.md
└── matters/
    ├── <slug>/
    │   ├── matter.md
    │   ├── history.md
    │   ├── notes.md
    │   └── outputs/
    └── _archived/
        └── <slug>/
```

**`CLAUDE.md`** is the practice-level practice profile. Under its `## Matter workspaces` heading sits the `Active matter:` line, the single source of truth for which matter is active. The skill keeps no separate state file. The `switch` subcommand edits the line, while `none` sets it to `none — practice-level context only`.

**`matters/<slug>/`** is the folder for one matter. A slug is the matter's name in lowercase with hyphens, for example `novacorp-fto`. When a user runs `new <slug>`, the skill tells Claude to look for that slug among both current and archived folders and, if it is already present, to ask the user to pick another.

**`matter.md`** records the client, counterparty, matter type, key facts and overrides.

**`history.md`** is a dated log of events, decisions, drafts and reviews.

**`notes.md`** holds free-form working notes.

**`outputs/`** is an optional subfolder for skill outputs that belong to the matter.

**`matters/_archived/<slug>/`** receives closed matters. The `close <slug>` subcommand moves `matters/<slug>/` there and logs the close date in `history.md`. It never deletes. An archived matter is not active, but it stays readable for retention and conflicts purposes.